**Threat model for the Cyber Defender Program: who needs one, what goes in it, how often do we update it?**

Under the Anthropic Cyber Defender Program Requirements (version 1.0, effective November 16, 2026), the written threat model applies only to Offensive Constrained Offerings, which make a Program Model available at the Red Team Access or Specialized Access tier.

It must identify reasonably foreseeable vectors for misusing a Program Model through the offering. Those include compromise of credentials capable of invoking a Program Model and use for other than cyber-defensive purposes. Each vector is mapped to its preventive and detective controls. Update the document at least annually and before any material change, and provide it to Anthropic with each submission.